**Requirements review: a weekly market digest**

A product team submitted seven requirements for a multi-agent digest, to be built on the Claude Managed Agents beta on Amazon Bedrock. Each one is marked as supported, substituted or rejected.

**R1. One lead agent delegates to several others.** Supported through the `coordinator` multiagent type, the only type offered. The draft also mentions advisors and `multiagent_20261001`, and neither is available.

**R2. Use dynamic workflows.** Rejected. The feature is absent on Amazon Bedrock.

**R3. Run every Monday.** Substituted. Scheduled deployments are not available, so Amazon EventBridge Scheduler starts the sessions.

**R4. Choose where the model runs.** Substituted. There is no inference geo setting. The prefix of the model ID, such as `us.`, `eu.` or `global.`, determines the location.

**R5. Put a budget on each session.** Substituted. Session budgets are not available, so the application tracks the `usage` field of every session itself.

**R6. Use fast mode and session outcomes, and send a webhook on completion.** Rejected. All three are missing on this platform, as are dreams, which an appendix to the draft proposed.

**R7. Reuse the agent definitions written from the Claude API guides.** Supported only after edits. Every new agent needs an inference profile ID in `model`, for example `us.anthropic.claude-sonnet-5-5` in a US region, and an IAM role in `execution_identity`. In a coordinator's session, the subagents run as the session's role and not as the role in their own agent definitions.